A Claude Managed Agents (beta) session does not have to run to completion untouched. While it is running, a developer can interrupt it or redirect it, and can also send it events and stream its responses. After an interrupt, the application skips any custom tool call that closed before it ran. All of these interactions go through the session event stream.